**What `new_tab` needs beyond the other tab members**

`new_tab` belongs with `switch_tab`, `close_tab`, and `list_tabs` as a tab-management member of the Claude API's browser use tool (`browser_toolset_20260801`). A successful result for any of them has exactly one `browser_state` block as its `content`, with no text or image, since the API renders the result from it. `new_tab` also requires exactly one `tab_opened` matching the active tab, as in this `content`:

```json
[
  {
    "type": "browser_state",
    "tabs": [
      { "tab_id": "tab-1", "title": "Documentation", "url": "https://example.com/docs" },
      { "tab_id": "tab-2", "title": "Pricing", "url": "https://example.com/pricing", "active": true }
    ],
    "state_changes": [{ "type": "tab_opened", "tab_id": "tab-2" }]
  }
]
```